`quickdesign init`, the bootstrap command of the QuickDesign CLI, deliberately does not run automatically after `npm install` of @quickdesign/cli. The README gives two reasons: an automatic run would break CI and scripted installs, and it would silently change `~/.claude/skills/` without consent. The user runs it once, on purpose, the first time the CLI is used on a machine. Afterwards the login can be verified:

```bash
quickdesign init
quickdesign whoami
```